**Agent IDs and `{"type": "self"}` as roster entries**

`subagents.predefined_agents`, part of a `multiagent_20261001` block in Claude Managed Agents (beta), lists the agents a lead can spawn as threads. An entry can be an agent ID, which points to another agent running on its own `model`, `system` and `tools`. It can also be the object `{"type": "self"}`, which stands for a copy of the lead. The two forms may sit together, as in this Python SDK list where `worker` is a previously created agent:

```python
"predefined_agents": [worker.id, {"type": "self"}]
```